**Q: We run Ruby workloads on both AWS and Vertex. When did the Anthropic SDK get a client for Claude Platform on AWS, AWS SSO support and a European Vertex region?**

Those were three separate releases of the Anthropic Ruby SDK in spring 2026. The Vertex EU region came first, in version 1.33.0 on 2026-04-10. AWS SSO config resolution followed in version 1.39.0 on 2026-05-06. The AWS client for Claude Platform on AWS was added last, in version 1.40.0 on 2026-05-11.

Because the AWS client is the newest of the three, version 1.40.0 or later comes after all of them. A service that only needs the Vertex EU region has had support since 1.33.0.